**Does Zoom's Windows SDK tell me when some AI feature can't be shut off?**

It does, through two callbacks of `IMeetingAICompanionCtrlEvent`, the event interface for the AI Companion controller in the Zoom Meeting SDK for Windows. `onAICompanionFeatureCanNotBeTurnedOff(IList<AICompanionFeature>* features)` lists the features that cannot be turned off. The partner-built Zoom plugin in Anthropic's knowledge-work-plugins repository null-checks that list and iterates it with `GetCount()` and `GetItem(i)`. The second callback, `onHostUnsupportedStopNotesRequest()`, takes no parameters and signals that the host's client doesn't support stopping Notes.

```cpp
if (features) {
    for (int i = 0; i < features->GetCount(); i++) {
        AICompanionFeature feature = features->GetItem(i);
        // Handle each feature
    }
}
```